`inference_geo` sets the inference geography of a single request on Claude Platform on AWS. With the Python SDK's `AnthropicAWS` client, the value `"us"` keeps inference within US data centers, at a 1.1x pricing multiplier. This call to Claude Opus 5.6 passes it to `client.messages.create`:

```python
from anthropic import AnthropicAWS

client = AnthropicAWS()
message = client.messages.create(
    model="claude-opus-5-6",
    max_tokens=1024,
    inference_geo="us",
    messages=[{"role": "user", "content": "Hello!"}],
)
print(message)
```